A startup engineer uses Claude Code for two jobs: getting example code for agents built on Anthropic's API, and running reviews of her changes. After an update she spots two differences. The example environments are set up with restricted network access, and the review output is missing a link she used to see.

Both come from Claude Code 2.1.286. The release changed the Managed Agents examples in the `claude-api` skill so that they create environments with limited networking. An environment she builds by following those examples has limited networking for that reason.

The release also removed the browser link from the review output. This applies to both forms of the command:

```
/ultrareview
claude ultrareview
```

The missing link is therefore a deliberate removal in 2.1.286, and the slash command and the command-line form behave the same in this respect.